**What the GKE recovery reinstall of `cma-sandboxes` deletes**

The recovery reinstall of `cma-sandboxes`, the Helm chart for Claude Managed Agents self-hosted sandboxes, is used when GKE removed the `v1alpha1` Agent Sandbox API before the release moved to `v1beta1`. It deletes the SandboxTemplate and the SandboxWarmPool, which Helm cannot update, along with Helm's history of the release, and then installs over the remaining objects. Sandboxes, volumes and network policies are left intact. Before installing, take `gke.sandboxAPIVersion` out of the settings file. Leave every other `egress` and `gke` setting as the release has it, since this install removes no policy that different settings would drop.